`latest_version_id` should be read from the plugin and saved before every version upload to the Claude Enterprise Plugins API. The saved value is what lets a pipeline determine afterward whether a failed `POST /v1/organizations/plugins/{plugin_id}/versions` request was stored. That question arises with any `5xx` other than `503 registration_pending`, because the version might exist despite the error. With `503 registration_pending`, the version is known to be stored.